**Turning a Python function into a Claude tool with `@beta_tool`**

An aquarium supply shop lets Claude check stock levels. The developer keeps a hand-typed description of the lookup function's arguments beside the function itself, and last week a renamed argument left the two out of step.

Letting Claude call your code is tool use, also known as function calling, and the Anthropic Python SDK has helpers for defining and running tools as pure Python functions. The `@beta_tool` decorator generates the tool schema, the description of the tool that Claude receives, from the function's signature and docstring:

```python
import json
from anthropic import Anthropic, beta_tool

client = Anthropic()


@beta_tool
def check_stock(product: str) -> str:
    """Check how many units of a product are in stock.

    Args:
        product: The product name, for example, sponge filter
    Returns:
        A JSON-encoded string with the product and the quantity.
    """
    return json.dumps({"product": product, "quantity": 12})
```

The function is now the only definition to maintain. Pass it as `tools=[check_stock]` to `client.beta.messages.tool_runner()`, under the SDK's `beta` namespace, to have it run.